Every Friday, Ilse pastes commit logs and diffs from her firmware repository into a prompt so that her agent can draft a progress summary. She would rather the agent look at the repository itself, and perhaps later create a branch and commit a change.

The Git MCP server does this for an agent built with the Claude Agent SDK for Python. An MCP (Model Context Protocol) server supplies an agent with tools for an external system, and this one adds 13 Git-specific tools. They let the agent examine commit history, check file changes, create branches and even make commits, so it can take part in the development workflow instead of only observing.

```python
git_mcp = {
    "git": {
        "command": "uv",
        "args": ["run", "python", "-m", "mcp_server_git", "--repository", git_repo_root],
    }
}
```

Ilse sets `git_repo_root` to her repository's root path and passes `mcp_servers=git_mcp` and `allowed_tools=["mcp__git"]` to `ClaudeAgentOptions`.